**Q: Is there a guiding idea behind how Anthropic's comps-analysis skill approaches building a peer comparison?**

A: The comps-analysis skill in anthropics/financial-services states its philosophy in one line: "Build the right structure first, then let the data tell the story." In practice that describes an order of work for a comparable company analysis, or comp. Claude is told to start with headers that force strategic thinking about what matters, then input clean data, build transparent formulas and let the statistics emerge automatically. The skill also sets a standard for the finished sheet, holding that a good comp should be immediately readable by someone who didn't build it.